A procurement analyst at a retailer is reviewing Claude spending caps and wants to flag the ones that were lifted automatically and are due to be reverted. The place to look is the `auto_raise` field of the `SpendLimit` object, the configured cap on metered spend in the Claude platform's organization API.

The field is read-only. When the limit has an automatic raise, `auto_raise` holds a `SpendLimitAutoRaise` object describing it. When there is none, the field is `null`:

```json
{
  "type": "spend_limit",
  "auto_raise": null
}
```

Only one kind of limit can carry an automatic raise: a Claude Enterprise member's per-user limit. The analyst can therefore confine her check to those per-user limits and flag each one whose `auto_raise` is not `null`.